A site reliability engineer has been re-running a check in a tight loop to catch new incidents. She would rather have the MCP server push them to a script as they happen.

`mcpdo`, the experimental MCP Inspector connection client, does this with `events/stream`, which opens a push subscription on the connection:

```bash
mcpdo @my-server events/stream incident.created
```

Every message becomes one line, of kind `subscribed`, `active`, `event`, `gap`, `error` or `reconnect`, and output continues until Ctrl+C. Arguments go after the name as `key:=value`, and `--cursor` resumes from a given position. If the server closes the subscription, a final `terminated` line gives the reason and the command exits, so her script sees EOF. Streaming requires a modern connection (protocol 2026-07-28 or later) and a server advertising the MCP Events extension.